`computer_toolset_20260801` is the only computer use version that some Claude models accept. Claude Opus 5.5 (`claude-opus-5-5`) on the Claude API is one example: a request that declares an earlier tool version, such as `computer_20251124` or `computer_20250124`, gets a 400 error. For such a model, the `tools` array needs this entry:

```json
{"type": "computer_toolset_20260801"}
```